To put a price on each routed ticket, an evaluation needs to know how many tokens went into Claude and how many came out. Those input and output counts are the basis for cost per classification, one of the two metrics in Anthropic's ticket routing evaluation example. With the Anthropic Python SDK, the counts are read from the response object of the Claude API call, in the attribute `message.usage`:

```python
usage = message.usage
```